**My manager asked whether we can bet next quarter's production release on Linked billing. What should I tell her?**

Tell her that it rests on prerelease software. Linked billing apps are built on Claude Platform OAuth, which is a Beta Service. Anthropic warns that it might not be suitable for production use, and its endpoints, parameters and behavior can change during the beta, so an integration written today may need updates.

On the legal side, it is provided under your agreement with Anthropic, such as the Commercial Terms of Service (https://www.anthropic.com/legal/commercial-terms), and under the Service Specific Terms (https://www.anthropic.com/legal/service-specific-terms). Both the possibility of change and those terms belong in her decision.